The Claude Academy tutorial "Claude for nonprofits in action: AI policy" demonstrates how Claude answers a development associate who asks about connecting tools or sharing donor information. Claude checks the AI use policy that belongs to her own organization and then tells her what it says. The answer she receives in the tutorial therefore rests on her nonprofit's own policy.